"Our goal was to reduce time on repeatable, structured work so the team could focus on strategy and relationships." That statement explains why a South Australian nonprofit with a small corporate services team looked for what it called "a way to multiply output." Both phrases appear in a Claude customer case study and come from YMCA South Australia's Head of Marketing and Technology, Devan Seamans.